**New to streaming here. With `"stream": true`, which events tell me that a Bash command is being written by the code execution tool?**

Watch for two event types, which the Claude API sends as they occur. First, `content_block_start` opens a `server_tool_use` block whose `name` identifies the sub-tool, for example `bash_code_execution`. After that, `content_block_delta` events of type `input_json_delta` deliver the sub-tool's input as partial JSON in the `partial_json` field.

```sse
event: content_block_start
data: {"type": "content_block_start", "index": 1, "content_block": {"type": "server_tool_use", "id": "srvtoolu_xyz789", "name": "bash_code_execution"}}

event: content_block_delta
data: {"type": "content_block_delta", "index": 1, "delta": {"type": "input_json_delta", "partial_json": "{\"command\": \"python analyze.py\"}"}}
```

Here the delta's `index` of 1 matches the block that was opened, and the streamed input is the command `python analyze.py`.